Whenever an AI answer looks off, Tomás, a real estate agent, asks the same thing again and hopes. Sometimes it helps; often he gets a different wrong answer.

The Claude Academy course "AI capabilities and limitations" replaces that habit with a diagnostic for any unexpected output:

1. Name which property is in play: Next Token Prediction, Knowledge, Working Memory or Steerability.
2. Place the task on that property's spectrum from capability to limitation.
3. Apply a targeted fix instead of a generic retry.

If the cause is a knowledge gap, the fix may be web search or his own sources. If it is working memory, re-supplying critical information may help. The course also connects the four properties to the 4D Framework (Delegation, Description, Discernment, Diligence) and practices calibrated trust by locating tasks on each continuum.